A DevOps engineer named Idris wrote his team's plugin catalog directly into a Claude Code settings file under the name `claude-plugins-v2`. The catalog has stopped loading, and his first impulse is to remove it straight away.

The name imitates an official plugin marketplace, so Claude Code refuses it. From v2.1.282, `claude plugin list` and `/plugin` show the refusal:

```text
Claude Code refuses the marketplace name "claude-plugins-v2"
```

Order matters in his case. When a settings file declares the marketplace inline, the message tells you to rename its entry before you remove the old name. In Claude Code v2.1.292 or later, the message lists the steps.

Idris renames the settings entry to `infra-plugins` first and removes the old name second. He keeps in mind that removing a marketplace also uninstalls its plugins and deletes their data, options, and secrets where it can.